**Giving teachers their own practice with the 4Ds**

Teachers who attend an AI Fluency session for pK-12 educators can practice the 4Ds on their own, using a hands-on companion that the facilitator passes out to them. Of the three pieces in the Claude Academy AI Fluency for pK-12 Train the Trainer kit, the one meant for this job is the learner workbook.